After each reply, overwrite the identifier your code remembers with the `id` of the response that just arrived. That `id` is the handle the server uses: on the opening create request, the Claude Messages API files the whole conversation, with Claude's answer, under it. The next request hands the newest handle back:

```json
"thread": {"type": "continue", "previous_message_id": "<previous id>"}
```

Repeating this forms a chain of responses, which is how message threads (beta header `message-threads-2026-08-12`) advance, and the field carrying each link is `previous_message_id`.